**Q: Estimator here, long time in the job. If Claude for Manufacturing lists every figure and its origin in a table, do the actual values of our rates get printed there as well?**

Not automatically. In Anthropic's Claude for Manufacturing plugin, `shared/computed-figures.md` leaves rates under a separate file, `secret-config.md`. That applies whether a rate is read from an `MFG_*` variable or from the plant profile. The figures block, which is the code-produced table with one row per reported figure, names where the rate came from. The value itself appears only where the audience rule allows. A reader can therefore see a rate's origin in the block even when the number is not shown.